**Leaving `clientId` out of a GitHub entry**

`clientId` holds a GitHub OAuth app client ID in a GitHub entry of `managedMcpServers`, a managed-configuration key of Claude Desktop on 3P (third-party). When the field is absent, pressing **Connect** asks whether Claude may use the person's GitHub CLI (`gh`) sign-in. Claude then receives all of that sign-in's access. The entry's `toolsets`, `readOnly` and `toolPolicy` settings are the limits that apply to it.